After adding a second tool to his Rust MCP (Model Context Protocol) server, Andrei noticed he was pasting the same lines into both: convert a struct to JSON, wrap a string, attach one to the other.

The Rust weather server tutorial for the `rmcp` crate moves that work into a helper called `dual_channel_result`. It accepts the readable text and any value that implements `Serialize`:

```rust
fn dual_channel_result(
    text: String,
    structured: impl Serialize,
) -> Result<CallToolResult, ErrorData> {
    let value = serde_json::to_value(structured).map_err(|e| {
        ErrorData::internal_error(format!("failed to serialize structured content: {e}"), None)
    })?;
    let mut result = CallToolResult::success(vec![ContentBlock::text(text)]);
    result.structured_content = Some(value);
    Ok(result)
}
```

The helper first serializes the data with `serde_json::to_value`, then builds a successful result from the text, and finally sets `structured_content`. Andrei's alert tool can end with the single line `dual_channel_result(text, &alerts)`.